A buyer who wonders whether they are overpaying for software or AI won't find out by searching the internet, according to one plugin listing in the Claude marketplace. The reason it gives is that pricing for these products isn't public. Tropic, the subject of that listing, claims that it will supply the answer a search cannot, by benchmarking the buyer's pricing once connected to Claude.